# Conversation history on the Messages API: threads, prefixes, and thinking blocks

A multi-turn application has to decide where earlier turns are kept and what happens when they change. Two releases from November 2026 affected those decisions.

**Keeping history on the server.** Message threads entered beta on November 2, 2026, behind the `message-threads-2026-08-12` beta header. The API held the conversation, so every request after the first carried only the new messages. Long conversations and agent loops gained smaller requests and a lower time to first token. Threads were short-lived: one expired 5 minutes after its last request and was deleted no more than 1 hour after its last use. The beta covered the Claude API, Claude Platform on AWS, Claude Models on Google Cloud (Anthropic managed), and Claude in Microsoft Foundry.

**Changing what came earlier.** Claude Fable 5.2 and Claude Mythos 5.2, launched on November 9, 2026, broke with Claude Fable 5.1 over the prefix check. If `prefix_mismatch_behavior` was left unset, failing that check produced a 400 error, whatever the account. Code that alters `system`, `tools`, or earlier messages needed to be found before the switch to these models.

**Carrying reasoning forward.** Thinking blocks from Claude Fable 5.2 and Claude Mythos 5.2 had two limits. No other model read them, so when a conversation switched models the API dropped the blocks and raised no error, another departure from Claude Fable 5.1. The blocks were also tied to their origin: they worked only in the account that produced them or in an account linked to it. A saved transcript moved to an unrelated account therefore couldn't reuse them.